**Q: Our coding agent on Claude Sonnet 5.6 should think less once it reaches routine cleanup work. Editing `output_config.effort` rewrites the cache each time. Any way around it?**

Yes, in beta. A top-level effort change always invalidates the messages cache on the Claude API. Leave the top-level setting alone and append an empty system message to `messages` that carries the new level, filling in the effort value you want:

```
{"role": "system", "content": [], "output_config": {"effort": ...}}
```

Send the header `mid-conversation-output-config-2026-07-01` with the request. The message lands after the cached prefix, so the history before it still matches.

Supported models are Claude Fable 5.2, Mythos 5.2, Fable 5.1, Mythos 5.1, Opus 5.6, Opus 5.5, Opus 5, Sonnet 5.6, Sonnet 5.5 and Haiku 5.5 (thinking on only). Your model qualifies.